**The Claude Tag Analytics page**

The Analytics page for Claude Tag, found in claude.ai under Analytics › Claude Tag, reports what Claude's work in your Slack workspace costs. It shows spend to date and projected spend, spend broken down by channel, and spend broken down by kind of work. Anyone who can view the Analytics dashboard can open it. The page is read-only, so nothing on it changes a setting.